**Q: TypeScript Agent SDK, Zod schema. How do I let Claude skip a field?**

Chain `.optional()` onto that field. In the Claude Agent SDK for TypeScript, the input schema passed to `tool()` is written with Zod, and `.optional()` lets Claude omit the parameter. Your handler then supplies the default. Below, `hours` is an integer from 1 to 24, and the handler falls back to 12 when Claude leaves it out. The `.describe()` call gives the field a description that Claude sees.

```typescript
import { tool } from "@anthropic-ai/claude-agent-sdk";
import { z } from "zod";

const getPrecipitationChance = tool(
  "get_precipitation_chance",
  "Get the hourly precipitation probability for a location",
  {
    latitude: z.number(),
    longitude: z.number(),
    hours: z.number().int().min(1).max(24).optional()
      .describe("How many hours of forecast to return")
  },
  async (args) => {
    const hours = args.hours ?? 12;
    return { content: [{ type: "text", text: `Next ${hours} hours: ...` }] };
  }
);
```